A pub-quiz question writer on Claude Opus 5.6 mixes tools that run on the server with a local duplicate-checker. Its one-turn reminder, "Avoid questions whose answers change yearly," seems to persist through some long runs and vanish in others.

That pattern matches how turn-scoped system messages work on the Messages API (`clear_at: "next_user_message"`, beta header `mid-conversation-system-clear-at-2026-08-21`). Only a later user message clears one; assistant turns never do. A server-side tool loop, or an assistant turn paused with `pause_turn`, adds no user message, so the reminder still renders when the turn continues and needs no repeat. The local checker is different: its `tool_result` goes back in a user message, which clears the reminder. In such a client-side loop, append a fresh copy after each `tool_result` message and leave old copies untouched. Claude Sonnet 5.5 might ignore a reminder that follows every tool result, so send it less often on that model.